**Enough permission to manage links, without the Admin API**

While creating the federation rule for your app's operator service account, you may wonder whether managing customers calls for `org:admin`, the scope spanning the entire Admin API. Leave that scope off the rule. The work a back end does in Claude Platform's Linked billing beta, such as making user profiles, looking up whether a customer is linked and unlinking customers, relies on the scope the rule starts with, `workspace:developer`.